Adding `--force` to `ant apply` lifts the refusal that the `ant` CLI raises when a Claude API resource was changed, archived or deleted outside the files, for example in the Claude Console. The apply then overwrites the edit or creates a replacement.

```bash
ant apply --force
```

Check first that nobody made other changes, since those are overwritten too. Pausing or unpausing a deployment counts as an outside edit, and the flag does not unpause a paused deployment.